Prompt Chaining, Routing and Multi-LLM Parallelization are three common agent workflows with minimal example implementations in the `patterns/agents` directory of `anthropics/claude-cookbooks` on GitHub. That directory holds the Building Effective Agents Cookbook, the reference implementation for the blog post by Erik Schluntz and Barry Zhang, and its README lists these three together under the heading Basic Building Blocks.